**Shipping reference material and scripts with a skill**

Instructions often depend on a document to consult and a program to execute. For a notebook audit, the instructions in `SKILL.md` point at `style_guide.md` for reference and run `validate_notebook.py` as a script. When a Claude Managed Agents session (beta `managed-agents-2026-04-01`, Anthropic-hosted `anthropic_cloud` environment) mounts a GitHub repository, supporting files like these can be kept next to `SKILL.md`. All three live in the skill's own directory, here `.claude/skills/cookbook-audit/`.

```
.claude/skills/cookbook-audit/SKILL.md               (frontmatter, then instructions)
.claude/skills/cookbook-audit/style_guide.md         (reference file)
.claude/skills/cookbook-audit/validate_notebook.py   (script)
```